Verifying a phone number while creating a Claude account is its own process, distinct from receiving a code by text at every sign-in. A person who wants those sign-in codes sets up a different feature at claude.ai in a web browser, from Settings > Account: two-step verification by text message. That feature covers Free, Pro, Max, Ultra, and Team plans and excludes users in organizations that are on the Enterprise plan or that require single sign-on (SSO).